**Does capitalization in tool names affect a regex tool search?**

Capital letters make no difference when Claude matches tools by pattern, because the matching is case-insensitive. The patterns follow the syntax of Python's `re.search()`, are capped at 200 characters, and are regular expressions instead of sentences in natural language. These rules belong to the regex variant of the Claude API's tool search tool, which finds tool definitions on demand for Claude 4.5 and later models. Its type identifier is `tool_search_tool_regex_20251119`.